A thread's `usage` object reports tokens, active seconds, server tool requests and list cost in the sample response of List Session Threads, from the Claude API's beta Managed Agents API on Amazon Bedrock. Inside `list_cost`, the `amount` is a string and not a number, and it is paired with a `currency`.

```json
"usage": {
  "active_seconds": 0,
  "cache_creation": {
    "ephemeral_1h_input_tokens": 0,
    "ephemeral_5m_input_tokens": 0
  },
  "cache_read_input_tokens": 0,
  "input_tokens": 0,
  "list_cost": {
    "amount": "2500",
    "currency": "USD"
  },
  "output_tokens": 0,
  "server_tool_use": {
    "web_fetch_requests": 0,
    "web_search_requests": 3
  }
}
```